# How to start Claude Approvals in observe mode

Claude Approvals is a GitHub pull request check that reports who still has to approve a change, according to a policy file. It is a public beta for Claude organizations on Team and Enterprise plans, as part of Claude Ship, on github.com including GitHub Enterprise Cloud.

1. **Confirm eligibility.** Approvals is unavailable with Zero Data Retention enabled, the HIPAA configuration applied, or customer-managed encryption keys (CMEK). Organizations with FERPA or Access Transparency settings can't start it.

2. **Write the policy in observe mode.** Put your rules in `.claude/approvals.yml` and set `mode: observe`. In this mode the policy isn't enforced, and the **Claude Approvals** check shows what the policy would decide.

3. **Decide about automatic reviews before merging.** Observe mode doesn't protect them. Whether a policy is observed or enforced, automatic Code Reviews normally stop on a pull request whose changed files are each under a directory with a policy file, unless a rule for those files names the `claude/code_review` classifier.

4. **Expect charges from the start.** Reviews and classifier runs are billed in observe mode. Approvals draws on your organization's usage credits, by tokens, for the Code Reviews and classifier runs that a policy starts. A classifier gives a model's judgment on a question such as how risky a change is.

5. **Merge the file into the default branch.** Once the prerequisites are met, anyone who can merge a policy file there can turn Approvals on.

6. **Read the results on pull requests.** A check title that starts with **(observe mode)** means that the policy wasn't enforced when the check ran. The title says what's still needed, for example **Waiting on human review from any person (1/2)**, and Claude posts a comment with the reasons. Approvals also has comment commands for working with it on a pull request.